Between classes, a fourth-grade teacher asks for tiered reading materials and is unsure whether she wants finished documents or a preview. Step 4 of Anthropic's k12-lesson-differentiation skill (repository anthropics/k12-teacher-skills) puts that choice to her: "Should I build a full classroom-ready set (teacher plan + three tier documents, as editable, printable documents), or do you want to see a quick draft first?" The options are **Go ahead and build it** and **Quick draft first**.

The offer is its own separate question, sent alongside anything Claude asks before Step 2 (state, source lesson, learner needs), or alone when nothing else needs asking. The full set is the default. A reply that picks or asks for the draft gets the draft. Any other reply runs Steps 2–3, standards grounding and the differentiation rules, and goes straight to Step 5, the output.